**Q: The comment in the cookbook code says "append the context to the original text chunk", so the context goes at the end of what gets embedded, correct?**

No, the context goes first. In the Claude Cookbook guide "Enhancing RAG with Contextual Retrieval" (September 13, 2024), the text sent for embedding is the Claude-generated context, then a blank line, then the original chunk. The Python line under that comment shows the order:

```python
"text_to_embed": f"{contextualized_text}\n\n{chunk['content']}",
```

`contextualized_text` is the short description situating the chunk in its document, and `chunk['content']` is the unmodified chunk. The combined string is longer than the chunk alone, and some embedding models have fixed input token limits. If contextual embeddings perform worse, the text may be getting truncated, and an embedding model with a larger context window is worth considering.